# Porting Reference: Naming a Claude Ticket Classifier Across SDK Languages

A company whose services are written in several languages may wrap the same Claude ticket classification call more than once. Anthropic's ticket routing example uses these identifiers.

| Language | Function | Ticket argument | Expected label (evaluation only) |
|---|---|---|---|
| Python | `classify_support_request()` | `ticket_contents` | `actual_intent` |
| TypeScript, Go, Java | `classifySupportRequest()` | `ticketContents` | `actualIntent` |
| C# | `ClassifySupportRequest()` | `ticketContents` | `actualIntent` |
| PHP | `classifySupportRequest()` | `$ticketContents` | `$actualIntent` |

## Which signature to start from

On a fresh build, the function accepts the ticket as a string and returns two values: a one-sentence summary and the intent, meaning the category assigned to the ticket. In Python that is `return summary, intent`. One exception applies. If an automation built on traditional ML already routes your tickets, give the Claude wrapper that automation's signature rather than the example's.

## Behavior to carry over

Two details from the Python version are worth matching in a port.

The request contains exactly one message. The full classification prompt, already filled in with the ticket text, is sent under the `user` role in `client.messages.create(...)`:

```python
messages=[{"role": "user", "content": classification_prompt}]
```

Scoring in the evaluation version is an equality test. The expected label comes from your test cases, and both strings lose their surrounding whitespace before the comparison:

```python
correct = actual_intent.strip() == intent.strip()
```

Under that rule, `" Refund/Exchange "` matches `"Refund/Exchange"`, while `"Refund"` does not. A port that accepted partial matches would score some tickets differently from the Python example.